Nine conversation continuations at unchanged effort never triggered a re-bill of the full prompt prefix, while all three switches of the top-level effort setting did. Those counts, 0 of 9 against 3 of 3, come from a probe made directly against the raw API on a current top-tier Claude model. They show top-level effort changes on the Messages API invalidating the prompt cache in that test.